# Questions on round trips and tokens in browser use

These answers apply to the browser use tool (`browser_toolset_20260801`) on supported models such as `claude-fable-5-1` and `claude-opus-5-5`. A batch is an assistant turn containing several member calls, which the application's executor runs in order.

**Must each result include a screenshot?**
No. These models typically finish a batch with an observation call of their own: `screenshot`, `read_page` or `get_page_text`. A click can be answered with brief text such as `Clicked element ref_3.`

**Can the application show the page without being asked?**
Yes, and doing so saves a round trip. Add a fresh screenshot or accessibility tree as one more content block on the batch's final result. If that final call manages tabs, its result must be a lone `browser_state` block, so put the observation on the last result from a call that doesn't.

**Which observation is cheaper?**
For a typical page, reading the tree often costs fewer input tokens than a screenshot, and it supplies element references such as `ref_3` for immediate use. Large pages can be trimmed with `filter: "interactive"` on `read_page`, or by passing a container's `ref`. A screenshot is still the right tool for judging layout, images or rendering state.

**Does a new tree read replace the earlier references?**
It shouldn't renumber them. A reference is tied to the tab that produced it and lasts until that tab navigates or its DOM changes materially. If the executor renumbers before navigation, references the model still holds are silently invalidated.

**What if the executor can process only one call at a time per round trip?**
Set `disable_parallel_tool_use` to `true` within `tool_choice`. Each turn then contains no more than one member call. The price is additional round trips: a click, a typed query and an Enter press need three turns instead of one.